A person who wants to understand why disclosing AI use and owning the result matters can watch the video on the importance of diligence in Anthropic's course "AI Fluency: Framework and foundations." The idea is named Diligence in the 4D framework for AI Fluency. The document tied to that idea, which explains what AI did, what the author did and how the output was verified, is the AI diligence statement.